To keep a long contract from being summarized on a partial reading, the PDF can be split into page ranges, such as 1–10, 11–20 and 21–40 for a 40-page agreement, with the summary written only after every range has been analyzed. The `pages` parameter is the means of chunking the file. Claude is given this procedure, along with the rule "Always read the full document," by the contract-review skill of Anthropic's Small Business plugin.